**Why would the Claude SDK tool runner refuse a rewritten system prompt on turn five? It's just a request parameter, isn't it?**

A message thread is one likely cause. The tool runner (beta) uses a message thread by default where threads are available. On a thread, three things can't be edited: the system prompt, the tools, and the thread's fixed parameters. Changing any of them after the runner has sent them can fail.

To lift that limit, create the runner without a thread. A second hazard is separate from threads: on models with preserved thinking, editing the system prompt invalidates the thinking blocks after it, and the next request can get a 400 error. On models that support mid-conversation system messages, you can instead take over the history and append a system message after the turn's tool results.